A data analyst named Wen has a nightly job that builds a chart page. The plain version appears each morning without any approval, but the version with a download button doesn't go through the same way.

Wen's job is a Claude Code cloud scheduled task (research preview) whose runs use Accept edits mode rather than auto mode. In Accept edits mode, when the task's schedule or **Run now** starts a run, Claude can publish a new artifact, meaning a new page, without asking. That artifact starts private.

The download button changes the outcome. If the publish declares runtime capabilities for the page, such as connector calls or file downloads, Claude either asks first or can't add those capabilities. Wen can open the run from the task's detail page to answer a waiting permission prompt or see what Claude couldn't change.